Nadia administers cloud infrastructure for a sporting goods maker that reaches Claude through AWS. She needs to see what an agent has saved, and the credentials in her shell are an AWS access key, secret and session token.

On Claude Platform on AWS, the beta List Memories endpoint lists the memories (text documents) in a memory store. It uses a regional `aws-external-anthropic` host, and curl signs the request with SigV4:

```bash
curl https://aws-external-anthropic.$AWS_REGION.api.aws/v1/memory_stores/$MEMORY_STORE_ID/memories \
    -H 'anthropic-version: 2026-10-21' \
    -H 'anthropic-beta: agent-memory-2026-07-22' \
    --aws-sigv4 "aws:amz:$AWS_REGION:aws-external-anthropic" \
    --user "$AWS_ACCESS_KEY_ID:$AWS_SECRET_ACCESS_KEY" \
    -H "x-amz-security-token: $AWS_SESSION_TOKEN" \
    -H "anthropic-workspace-id: $ANTHROPIC_AWS_WORKSPACE_ID"
```

Her region appears in both the host and the `--aws-sigv4` string. The key pair goes in `--user`, the session token in `x-amz-security-token`, and the workspace ID in `anthropic-workspace-id`.